The season has ended for a touring theatre, and the developer behind its surtitle-drafting agent wants each production's run frozen: still available to read, but closed to further changes. A colleague asks whether they could unfreeze one if a play is revived.

Claude Managed Agents offers archiving for the freeze. With the `ant` CLI:

```sh
ant beta:sessions archive --session-id "$SID"
```

The session becomes read-only. The colleague's answer is no, because archiving is not reversible, so any run that might continue should be left alone. The session object has `archived_at`, a nullable ISO 8601 timestamp, which the developer can check by fetching the session with `ant beta:sessions retrieve --session-id "$SID"`. Archiving differs from deleting, which permanently removes the session, its event history, its container and its checkpoints.